**Q: A Managed Agents event tells me the evaluated permission, but I'd like to know which policy led to that outcome. Where does that show up?**

Look at `BetaManagedAgentsAgentToolEvaluation` in the beta Claude Managed Agents API. It names the resolved `permission_policy` that produced `evaluated_permission`. Its listed variants are:

- `BetaManagedAgentsAgentToolEvaluationAlwaysAllow`
- `BetaManagedAgentsAgentToolEvaluationAlwaysAsk`
- `BetaManagedAgentsAgentToolEvaluationAuto`

When the resolved policy is auto, the tool evaluation also carries the judgement itself, so you see both the policy and what was decided under it. Treat those three variants as non-exhaustive: the type is an open union, and clients must tolerate variants they don't know.